A portfolio manager reading an initiation report wants to know which exhibits should back up the price target. The initiating-coverage skill in Anthropic's financial-services repository sets seven required valuation charts, numbered 28 to 34 in its Task 4 chart index. Two cover the discounted cash flow (DCF) work: the DCF sensitivity heatmap (chart_28) and the DCF valuation waterfall (29). Two compare the company with peers: the trading comps scatter plot (30) and the peer multiples comparison (31). The valuation football field (32) shows ranges as horizontal bars. Price target scenarios (33) and historical valuation multiples (34) complete the group. Of the seven, chart_28 and chart_32 are also mandatory, so they must be present.